**Which URL do I hit to check that one of my organization's telemetry destinations works?**

Use the Claude API's Test a Telemetry Destination endpoint, part of the beta organization API. The method is POST and the path is:

```
POST /v1/organizations/telemetry_destinations/{destination_id}/test
```

Replace `{destination_id}` with the ID of the destination you want to check. The call sends a single test span to that destination and tells you how the destination responded. On the Claude API the full address begins with `https://api.anthropic.com`, so a complete URL looks like `https://api.anthropic.com/v1/organizations/telemetry_destinations/$DESTINATION_ID/test`.